An event record for a matter begins with the intake itself. Entry zero is dated and titled "Matter opened", and it states how the matter arrived, who brought it in, a summary of the initial triage, which outside counsel was assigned and whether a legal hold was issued. Later events are only appended, with the newest placed at the top. The file is `matters/[slug]/history.md`, seeded by the `/matter-intake` skill in the litigation-legal plugin of anthropics/claude-for-legal.